**Decision Guide: Claude Design, Claude Slides or Claude Code?**

This guide follows the advice of Anthropic product designer Nate Parrott, who built Claude Design, as he gave it in a July 24, 2026 article while Claude Design was in beta.

**If you are shipping production software,** stay with Claude Code. Parrott's dividing line is that Claude Code is for coding.

**If you are still forming an idea,** use Claude Design. It covers the other parts of design work: early ideation, collaboration, and winning buy-in on a direction before anyone commits to building it. Claude supplies options and starting points so that you do not face a blank canvas. The judgment stays with you, since you pick what is good, either a single version or a combination of several.

**If you need a logo,** Claude Design is a poor fit. It has no image model and was not built for image generation. People have tried anyway, Parrott notes, but the better approach is to bring in the logo and assets you already have.

**If you need a slide deck,** begin with Claude Slides, the dedicated starting point created because decks were among the most common things people made with Claude Design. You can request it in any conversation with Claude or start it from the Artifacts tab.

**If you are already in a Claude Code session,** you can stay there, because Claude Design works inside Claude Code. Ask for a design from the open session, on desktop or in the terminal, or create, edit and sync design projects with this command:

```
/design
```

**If a design is ready to become software,** hand it to Claude Code, which continues from your existing work instead of starting over from a screenshot.